**The `agents` option with `tools` in the TypeScript Claude Agent SDK**

`agents` is a key in the `options` object passed to `query()` from `@anthropic-ai/claude-agent-sdk`. It maps a subagent name, such as `code-analyzer`, to an object with `description`, `prompt`, and `tools`. A subagent is a separate agent instance spawned by the main agent, and its `tools` array restricts what it can do. Alongside `agents`, the `allowedTools` array includes `Agent`, the tool through which Claude invokes subagents.

```typescript
import { query } from "@anthropic-ai/claude-agent-sdk";

for await (const message of query({
  prompt: "Analyze the architecture of this codebase",
  options: {
    allowedTools: ["Read", "Grep", "Glob", "Agent"],
    agents: {
      "code-analyzer": {
        description: "Static code analysis and architecture review",
        prompt: "Analyze code structure without making changes.",
        tools: ["Read", "Grep", "Glob"]
      }
    }
  }
})) {
  if ("result" in message) console.log(message.result);
}
```